**Q: My federation rule already uses `https://api.anthropic.com` as its audience and I'd rather not edit it. Can I adjust the MCP tunnel Helm chart instead?**

You can. The chart defaults to `api.anthropic.com` with no scheme, while the Claude Console's federation-rule form suggests `https://api.anthropic.com`. Those two strings have to match byte-for-byte, or authentication fails. To keep your rule as it is, override the chart's audience in `values.yaml`:

```yaml
api:
  wif:
    audience: "https://api.anthropic.com"
```

The alternative is to leave the chart's default alone and set the rule's audience to `api.anthropic.com`. Either fix works as long as both sides end up identical. This concerns programmatic access through Workload Identity Federation for MCP tunnels on Claude Platform, currently in research preview.